Reviewing a pull request, a senior developer named Wen sees three fields that all seem to label the same automation account. She wants to know how they differ and which one might be missing.

The code reads from `anthropic_service_accounts`, a data source in the public-beta Anthropic Terraform provider. Each entry in its `items` list carries three descriptive String attributes with separate jobs. `id` is the tagged ID of the service account. `name` is a slug identifier (a short text label) chosen by an admin. `description` is free text, and it is optional, so Wen should not assume that every account has one.

She suggests an output that shows the three together, all of them read-only:

```hcl
data "anthropic_service_accounts" "all" {}

output "labels" {
  value = [for sa in data.anthropic_service_accounts.all.items : {
    id          = sa.id
    name        = sa.name
    description = sa.description
  }]
}
```